A flag ramp proposal, as defined in the deploy-rollout triage reference of Anthropic's On-Call Kit, is a plan and not an action. When the proposed fix is to ramp a feature flag back down, a human executes it. The plan states the current %, the target %, the step size, the hold time per step, the one metric to watch at each hold, and the abort criterion. The file's fictional sample criterion reads: "checkout error rate not back under 2% within 10 min of the first step → stop and page the owner".